# Troubleshooting fallbacks in ClaudeForFoundationModels

These entries apply to `ClaudeForFoundationModels`, the beta Swift package for using Claude through Apple's Foundation Models framework (OS 27 betas). A fallback is a model, set with the `fallbacks:` parameter of `ClaudeLanguageModel`, on which the API retries a request that the requested model declined.

**A response contains an empty text segment.**
That segment marks a handover. The first model declined partway through its answer, and the fallback picked up from the text already written, so the result reads as a single answer. The response entry in the transcript names both models:

```swift
for case .response(let entry) in session.transcript {
  if let handover = entry.claudeHandovers.last {
    print("\(handover.fromModelID) declined, and \(handover.toModelID) finished the answer")
  }
}
```

**Later responses come from the fallback model but report no handover.**
This is expected. For about an hour after a fallback, the API sends the conversation's following requests directly to the fallback model, so there is no handover to report. Read `entry.claudeModelID` to learn which model served a given response.

**`session.usage` shows nothing for the declined attempt.**
The usage figure includes only the tokens of the model that served each response. A declined attempt's tokens are left out of it.

**A refusal came through even with `fallbacks: .serverDefault`.**
That setting applies the requested model's default fallback configuration, in which the API selects the fallback recommended for the policy area of the refusal. Where an area has no recommended fallback, the refusal stands.

**Fallbacks are configured, and the app uses `.proxied` authentication.**
With `.proxied`, requests pass through your own backend relay, which adds the credential server-side. Check that the relay forwards the `anthropic-beta` header, which fallbacks depend on.